**Which date should I treat as the beginning of our Access Transparency audit trail? We have older messages still in retention.**

Use the enablement date. Access Transparency, which logs human views of your covered content by Anthropic personnel to the Compliance API Activity Feed, applies from the time it is enabled for your organization or workspace. Allow for a delay of up to 2 hours between enabling it and your content being covered.

Those older messages are a gray area. Content already in your retention window at enablement might generate events when accessed, but Anthropic does not guarantee coverage for anything written before enablement. Reliable coverage starts on the date it was enabled.